A security engineer at a logistics company runs an internal dispatch assistant on Claude Platform. Her team keeps its data in its own Amazon S3 bucket, and she wants to see when Anthropic took on the IAM roles created for that bucket. She searches the AWS console in her usual region and finds nothing.

The bucket is customer-owned storage under Enterprise Frontier Safeguards (EFS), which is in beta. AWS CloudTrail logs a call in her account every time Anthropic assumes one of those roles. The records appear in CloudTrail **Event history**, in `us-east-2`. Because **Event history** displays a single AWS region at a time, she has to switch the console to `us-east-2` to find them. No setup is needed, and **Event history** holds these records for 90 days.